**Workload authorization grants for Claude Managed Agents on the Claude API**

Workload authorization grants are a part of agent identity in Claude Managed Agents. On the Claude API they launched in beta on December 8, 2026. They let an agent call an OAuth-protected MCP server as itself, and you have no secret to store for that call. Access is by request: to use them, fill in the form at https://claude.com/form/workload-authorization-grants.